Vendors at a farmers' market reserve stalls online, and the site's Python code decides that two addresses match after calling `.lower()` and trimming any `+tag`. The developer is about to reuse it for vendors who log in through Claude.

Sign in with Claude (beta) calls for a stricter comparison between the ID token's `email` claim and each address that the case-insensitive lookup returns. Only the letters A to Z are lowercased, in both addresses, since a built-in case function might change other letters too. After that, the whole addresses must be identical. Dots stay, and so does anything after a `+`.

```python
A_TO_Z = str.maketrans(
    "ABCDEFGHIJKLMNOPQRSTUVWXYZ", "abcdefghijklmnopqrstuvwxyz"
)

def same_address(claim: str, stored: str) -> bool:
    return claim.translate(A_TO_Z) == stored.translate(A_TO_Z)
```

`Ana@example.com` matches `ana@example.com`, while `ana+honey@example.com` matches neither.